**Does Anthropic's deprecations page apply only to the direct Claude API?**

*I'd always believed that anything bought through a cloud vendor runs on the vendor's calendar.*

That holds only for partner-operated platforms. The dates on Anthropic's model deprecations page cover four Anthropic-operated platforms:

- the Claude API
- Claude Platform on AWS
- Claude Models on Google Cloud (Anthropic managed)
- Microsoft Foundry

When one of the four has a different date for a model, the page states it next to the platform's name. Claude Opus 4.5 is an example: its listed retirement is January 22, 2027, but on Microsoft Foundry it's February 22, 2027 for Azure subscriptions that sent requests to it before January 22, 2027.

Amazon Bedrock and Claude Models on Google Cloud (Google managed) are the partner-operated platforms that set their own schedules.